A plugin added from Claude's directory is saved to the user's account, and its skills and commands work in several places. They are available in chat, both on the web and in the Chat tab of Claude Desktop. They are also available in Cowork, and in Claude Code sessions that are signed in with the same Claude account.